**If a web page my agent reads says "ignore your instructions," will Claude Sonnet 5.5 go along with it? And does guarding against that cost anything?**

That attack is called indirect prompt injection: malicious instructions that reach the model through tool results or other content it reads while doing a task. Claude Sonnet 5.5 is trained to resist it.

The training has a side effect. Claude Sonnet 5.5 sometimes treats a message that your user really typed as a possible injection, particularly when the text arrives inside a `tool_result` block or in a mid-conversation system message directly after a tool result. The model can then ignore the message or ask the user to confirm it. Send mid-task user input as a text block in the user turn, after the last `tool_result`.